A collection is one of the four setting kinds in Claude for Government Config. It accumulates entries from each level of the chain, the sequence of levels that runs from the Anthropic default through the tenant, tenant-wide group settings, the organization, and organization group settings. Connectors and plugins are collections. This differs from a list such as network hosts, which is a simple value and is replaced by a lower level's list.